**Two services, one credential store, different roles**

A school-bus routing product has an account service that sets up and removes a credential store for each district, and an analytics job that merely counts those stores. Both currently run with the same broad access.

On Claude Models on Google Cloud (Anthropic managed), such a store is a vault, and Google Cloud IAM splits its permissions along the same line. Only `roles/claude.user` and `roles/claude.admin` hold the ones that change something:

- `vaults.create` authorizes `POST /v1/vaults`.
- `vaults.update` changes a vault and creates, changes or deletes its credentials.
- `vaults.archive` archives a vault or a credential.
- `vaults.delete` authorizes `DELETE /v1/vaults/{vault_id}`.

The read-only pair, `vaults.get` and `vaults.list` (`GET /v1/vaults`), is in those two roles and also in `roles/claude.viewer`. The account service keeps `roles/claude.user`, and the analytics job moves to `roles/claude.viewer`, each granted on the Google Cloud project.